A head of legal wants deals to move faster and asks to make her team's risk setting the most permissive one. She has forgotten an older rule in the same configuration that sends every edit to the general counsel.

The `/commercial-legal:customize` skill, in the commercial-legal plugin of Anthropic's claude-for-legal repository, covers this case. It tells Claude to flag any change that would make the practice profile (the team's stored contract positions and preferences) internally inconsistent, and to ask which setting the user wants. The skill names two examples: an aggressive risk posture alongside "every redline needs GC approval", and a "sales-side" orientation alongside a purchasing-side playbook position.

Her request matches the first example. Claude is instructed to point out the tension between the two settings and ask her which one she wants.